**Q: `connector_tools_default_always_allow` is false. That guarantees every connector tool call waits for a human to approve it, yes?**

No. This Boolean, returned by the Compliance API endpoint `GET /v1/compliance/organizations/{organization_id}/settings`, reports whether members can choose "Always allow" for a connector tool. False removes that choice, but connector tools can still run without approval in some places, such as scheduled tasks.

If you go looking for a matching toggle and find none, that can be normal, because some organizations do not have an admin switch for this setting. For Cowork and cloud sessions, also read `cowork_mcp_always_allow_enabled`, which covers "Always allow" for connector tools that can make changes.